`--platform linux/amd64` in the build command for a Claude Enterprise MCP tunnel image that trusts a forward proxy is a sample value: swap it for the platform of your nodes or host. `registry.example.corp` likewise stands in for your registry, and `<chart-version>-1` for a tag of your choice, which must be new for each build. `<gateway-digest>` is the digest that you verified.

```bash
docker build --platform linux/amd64 --build-arg IMAGE=us-docker.pkg.dev/anthropic-public-registry/images/tunnel-gateway@<gateway-digest> \
  -t registry.example.corp/tunnel-gateway:<chart-version>-1 . &&
  docker push registry.example.corp/tunnel-gateway:<chart-version>-1
```